Priya leads a backend team whose coding assistant struggles with vague bug reports and loses the thread between work sessions. She wants to know whether a newer model is supposed to do better on exactly those points.

Anthropic addressed this in "Best practices for using Claude Opus 4.7 with Claude Code," published April 16, 2026. The company called Claude Opus 4.7 its strongest generally available model to date for coding, enterprise workflows and long-running agentic tasks. Anthropic said Opus 4.7 handles ambiguity better than Opus 4.6, is much more capable at finding bugs and reviewing code, carries context across sessions more reliably, and can reason through ambiguous tasks with less direction. These are Anthropic's own claims as of that date. Better bug finding, ambiguity handling and cross-session context match the problems Priya has, so Opus 4.7 in Claude Code is the model for her team to try.